**What happens if I run the equity research earnings command from Anthropic's financial-services repo and forget to say which quarter I mean?**

Claude is instructed to ask you. The earnings command in the equity-research plugin of anthropics/financial-services begins by telling Claude to parse the input for two items: a company name or ticker, and a quarter, written in a form such as Q3 2024 or Q2 FY25. When these are not provided, the command gives Claude two questions to put to the user: "What company's earnings would you like to analyze?" and "Which quarter? (e.g., Q3 2024)". This is Step 1 of the workflow, titled "Gather Information," and it comes before the check that the earnings data is current.